Two buttons sit in a wildlife-survey report builder: "Skip expert check" and "Cancel report." Both are wired to the same handler, so skipping the check also kills the report.

Both buttons send a `user.interrupt` in Claude Managed Agents (beta), and the scope is what must differ. The expert check is an advisor consultation: the primary thread asks a second model for guidance, and the platform runs that in a thread named `anthropic.advisor`. An interrupt carrying the advisor thread's `session_thread_id` abandons only the consultation. The agent receives a generic notice and keeps working on its turn, which suits the Skip button. A session-level interrupt, sent without `session_thread_id`, halts every thread including the primary, and terminates the advisor thread with no advice delivered. That one belongs to Cancel. The fix is to have Skip pass the advisor thread's id.